**Briefing: the "How we Claude Code" workshop at Code with Claude**

"How we Claude Code" is a hands-on workshop on the Code with Claude event agenda. Jason Schwartz of Anthropic is the listed presenter, and the session is scheduled for 45 minutes, from 10:00 to 10:45. Its subject is the everyday practice of Anthropic's own engineers: how they actually use Claude Code day to day.

*What participants do.* The workshop has two stages.

1. **Configure.** Attendees take a real repository and set it up the way Anthropic does internally. Four kinds of configuration are named in the session description: project context files, custom commands, hooks and subagents.
2. **Compare.** Attendees then run a single task twice. One run uses stock Claude Code, meaning the tool without that configuration, and the other uses tuned Claude Code, meaning the tool with the internal-style setup in place. Because the task is the same in both runs, participants can see for themselves what difference the setup makes.

The session description sums up the second stage in one sentence: "Then run the same task stock versus tuned and see the difference for yourself."

*Place on the agenda.* Of the sessions labelled as workshops that day, "How we Claude Code" comes first. The next one, "Ship your first Managed Agent" with Koki Yoshida of Anthropic, is scheduled for 11:00 to 11:45.